**`claude_directory_domain_removed`**

`claude_directory_domain_removed` is a Compliance API activity (`GET /v1/compliance/activities`) recording that an organization removed a domain name it had added, given in `domain` and separate from the organization's email domains. It is also recorded when an organization adds again a domain name that it did not prove in the time allowed. In that case the name is removed and added anew, so a `claude_directory_domain_added` record for the same name is created just after this one.

```json
{
  "type": "claude_directory_domain_removed",
  "domain": "example.com"
}
```